Mei is writing a new public class by hand for the Anthropic SDK for Java and cannot decide whether abbreviations in its name should be all capitals.

REVIEW.md in anthropics/anthropic-sdk-java settles this for new hand-written public names, parameters and options in PascalCase and camelCase. An initialism, an abbreviation made of first letters, must be written like a word: `ApiKey`, `AwsClient`, `UserId`. A product name that isn't an initialism must keep its capitals, as in `GitLab`. A reviewer reports a word in the wrong case as Important.

Two exceptions apply. The finding is not raised when the name overrides or implements an existing one, or when it is the same option on another client. Mei's class is new and fits neither exception, so any abbreviation in its name gets one capital followed by lowercase letters.